**`BetaManagedAgentsSystemMessageEvent`**

`BetaManagedAgentsSystemMessageEvent` is the system message event of Managed Agents (beta) in the Claude API, one of the server-sent events returned by `GET /v1/sessions/{session_id}/events/stream`. It represents a system message that comes in the middle of a conversation. The system-role content that it carries is appended to the session as a turn with `role: "system"`.